Credentials for the correct tunnel come in two parts in the Claude Enterprise procedure that fixes a wrong MCP tunnel domain or ID. **Store a connect token** is the first, and it is skipped where the install's token is already on the correct tunnel's page. **Let the correct tunnel trust your CA** is the second. Its steps split by where the certificate authority (CA) came from: the operator supplied the CA or server certificate, or setup created the CA. A research preview tunnel qualifies only on release 3.0.0 or later.